The author of a spreadsheet-cleanup agent wants to prompt Claude for a status note after a stretch of silence, but can't decide where in the loop the prompt belongs.

Anthropic's beta Python pattern on the Claude API places it after the tool results, as a turn-scoped system message (an instruction lasting until the next user message). Each step appends the assistant response, exits if Claude isn't calling a tool, appends the `tool_result` blocks, updates the silence count, and then checks the limits:

```python
messages.append({"role": "assistant", "content": response.content})
if response.stop_reason != "tool_use":
    break
messages.append({"role": "user", "content": results})

# update quiet_steps here
if quiet_steps >= QUIET_LIMIT and reminders < MAX_REMINDERS:
    messages.append(
        {"role": "system", "content": REMINDER, "clear_at": "next_user_message"}
    )
    quiet_steps = 0
    reminders += 1
```

`results` holds the tool results, `quiet_steps` counts steps that showed the user nothing, and `REMINDER` is the request text. Requests carry the betas `thinking-display-updates-2026-08-18` and `mid-conversation-system-clear-at-2026-08-21`.